Read-only access to CapIQ and FactSet in Anthropic's `market-researcher` managed-agent template (repository anthropics/financial-services) is given to a tier that never handles untrusted documents, which the template defines as third-party reports and issuer materials. Besides those two connectors, the tier works with the `Read`, `Grep`, `Glob` and `Agent` tools. Its members are the orchestrator and the `comps-spreader` worker.